A sudden rise in one Claude Enterprise member's spending shows up when two consecutive 7-day sums are compared. If the latest week is above the previous week by your chosen factor (three, for instance), the member deserves attention, either a conversation or a cap adjustment through the Spend Limits API's `POST /v1/organizations/spend_limits`. The inputs are 2 weeks of per-member daily cost rows from the Usage and Cost Analytics API, gathered per person using `group.actor.user_id`.